**Your MCP servers' tunnel needs a new home**

Say a Claude Enterprise MCP tunnel runs on a Docker Compose host today and should run in a different place next month. The same tunnel can be served from both locations for a while: bring up the tunnel stack at the destination, and take down the earlier install afterward. The order is add first, remove second. Moving a tunnel this way is one of the two uses of several installs, the other being continued service when a cluster or host stops.